**Same workspace, live calls and batches: who does the retrying when AWS KMS is unreachable?**

**Answer:** It depends on the API. When a Claude Platform workspace encrypts data with a customer-managed key (CMEK) and the key management service holding it can't be reached, requests can keep succeeding for up to an hour and then fail.

- **Messages API:** requests return a 503 error with the code `cmek_key_unreachable`. Retrying them is allowed, and it's your code's job.
- **Message Batches API:** the platform retries the requests for you, until your key is available or the batch expires.

A long enough outage can therefore outlast a batch, so restore access to your key management service. CMEK access comes through Enterprise Frontier Safeguards (beta) or Enterprise Data Controls.